**Q: We put `mcp__memory` in `disabledBuiltinTools` on Claude Desktop 3P. So Claude remembers nothing anywhere in the app now, Code included, right?**

Not quite. In Claude Desktop on third-party (3P), version 19.9903.0 or later, that entry stops Claude from reading or saving its memory notes (the Markdown files about the user's preferences, project context, and corrections) in tasks, chats, and scheduled tasks. That holds whether the work happens inside a project or outside one.

Code sessions are the exception. Claude Code keeps its own memory in those sessions, and the `mcp__memory` entry doesn't cover it. Treat the entry as a control over tasks, chats, and scheduled tasks only.